Every morning a small script at a veterinary clinic's software vendor sends one test message to `claude-opus-5-5`. If a reply comes back, the developer assumes the appointment-reminder writer is safe for another day. The script only proves that the model answered today. It says nothing about how long Anthropic has committed to keeping it available.

Claude Platform publishes that answer on its Model deprecations page, at https://platform.claude.com/docs/en/about-claude/model-deprecations. The page gives a model's lifecycle status, meaning where it stands between release and retirement, along with its retirement commitment.

Claude Opus 5.5, released September 22, 2026, has the status Active (legacy), and its retirement is set for not sooner than September 22, 2027. It remains available, though Anthropic suggests considering a migration to Claude Opus 5.6, the current Opus model.